**Stopping overnight bulk runs from a dictation app**

A voice-memo cleanup app should tidy transcripts one at a time as users record them. Its developer wants the service role unable to queue large background jobs, even if someone adds that code later.

On Claude Platform on AWS, an IAM policy with four statements does this: workspace-scoped real-time actions, `ListWorkspaces` with the STS tagging action on `"*"`, a conditioned token grant, and a Deny on batch actions. It assumes SigV4 signing. An API key caller also needs `aws-external-anthropic:CallWithBearerToken` in the second statement.

```json
{
  "Version": "2012-10-17",
  "Statement": [
    {
      "Effect": "Allow",
      "Action": [
        "aws-external-anthropic:CreateInference",
        "aws-external-anthropic:CountTokens",
        "aws-external-anthropic:GetModel",
        "aws-external-anthropic:ListModels",
        "aws-external-anthropic:GetWorkspace"
      ],
      "Resource": "arn:aws:aws-external-anthropic:*:*:workspace/*"
    },
    {
      "Effect": "Allow",
      "Action": ["aws-external-anthropic:ListWorkspaces", "sts:TagGetWebIdentityToken"],
      "Resource": "*"
    },
    {
      "Effect": "Allow",
      "Action": "sts:GetWebIdentityToken",
      "Resource": "*",
      "Condition": {
        "ForAnyValue:StringEquals": {
          "sts:IdentityTokenAudience": [
            "https://api.anthropic.com",
            "https://platform.claude.com"
          ]
        },
        "StringEquals": {
          "aws:CalledViaLast": "aws-external-anthropic.amazonaws.com"
        }
      }
    },
    {
      "Effect": "Deny",
      "Action": [
        "aws-external-anthropic:CreateBatchInference",
        "aws-external-anthropic:GetBatchInference",
        "aws-external-anthropic:ListBatchInferences"
      ],
      "Resource": "*"
    }
  ]
}
```